**Q: We want our CI to validate plugin marketplace zips on every commit, and a few teams also validate GitHub repos. How fast can we call these Claude endpoints?**

Budget for 10 requests per minute for your whole Claude Enterprise organization. In the Claude Plugins API, that limit is one pool for both validation endpoints: Validate Plugin Marketplace Archive (`POST /v1/organizations/plugin_marketplaces/validate_archive`) and Validate Plugin Marketplace Repository. If your CI sends seven archive checks in a minute, three remain for the teams checking repositories.

A second limit applies too. Every validation request also counts against the 300 requests per minute shared by Plugins API `GET` requests, so validating uses up some of the allowance for your reads.